**February 16, 2027 and site prompts in Claude in Chrome**

February 16, 2027 is when Claude Code's built-in safety check ends for all organizations. Until then, on versions 20.10192.0 through 20.12914.0 of Claude Desktop on third-party (3P), a task may still ask about sites in the Claude in Chrome extension even though it is in **Skip all approvals**. It asks unless the task's model supports Auto mode and `autoModeEnabled` is also `true`. Once the date passes, most sites need no approval in such a task. In all modes, admin-blocked sites can't be used and high-risk sites require a question per action.